When a request to Claude Fable 5.1 ends in a classifier refusal, the application has to deal with that outcome, and one option is to try the request again on a different Claude model. Claude Platform treats these two steps, handling the refusal and retrying on another model, together under one name: refusals and fallback.